Priya runs a small online shop for handmade ceramics and already uses Claude to draft product descriptions. She would like to handle her paid social advertising in the same place, from setting up new ads to checking how they performed last week.

The Claude marketplace lists a plugin for this called Facebook Ads by Markifact. It lets users create, manage and report on Facebook Ads in Claude, which covers the three jobs Priya has in mind. The plugin is made by Markifact, and it appears under two categories, Marketing and APIs, so Priya can recognize it by its maker and those labels. To start, she opens the Facebook Ads by Markifact listing and uses its "Add to Claude" link, which opens in a new tab.